A portfolio manager has a briefing due before the next FOMC meeting, two earnings previews to write and no technical staff to install anything. He asks whether a financial research addition to Claude suits his kind of work and how long connecting it would take.

Bigdata.com in the Claude marketplace is built for investors, analysts and portfolio managers, so his role is one of those named. The jobs it is built for are stock research, earnings previews and recaps, pre-FOMC briefings, competitor tracking and due diligence. Both of his deadlines fall on that list: the briefing is a pre-FOMC briefing, and the previews are earnings previews. On installation, the Bigdata.com listing says, "Connects in seconds, no setup." The listing page carries an "Add to Claude" link for adding it.